Gaps in a plant's time configuration, such as an undeclared timezone for bare timestamps, have to stop something if wrong answers are to be avoided. The stopping point is placed at whichever skill would produce the wrong answer, and initial setup carries on to completion regardless of the gap. This division between setup and downstream skills is drawn in `time-config.md`, the time-configuration reference used by the `onboarding` skill of the Claude for Manufacturing plugin.